**Since our own login page sits between the app and Sign in with Claude, I assume the page handles all the security values and the app can stay dumb?**

The app still has work to do. When it opens your login page, it sends its own `state` and its own code challenge. On return it checks that `state` matches, then redeems the single-use code with its verifier, the value behind the challenge.

Going through your page doesn't relax the other rules of Sign in with Claude, which is a beta service. As with a sign-in that the app runs itself, nobody may paste the callback's URL or a code from it into the app, and sign-ins must not start where the callback can't reach the device that began them.